**`resources/read` and `completion/complete` in MCP**

Two methods of the Model Context Protocol (MCP) come into play when an application works with resources, the data that servers expose as model context. `resources/read` retrieves a resource's contents and returns the resource data with metadata. `completion/complete` suggests parameter values and returns an array of suggested values. Servers that declare the `completions` capability can offer such suggestions for template parameters, like `city` in `weather://forecast/{city}/{date}`.